Two pricing requests from a print shop's quoting agent arrive close together, one for posters and one for business cards. The developer's Python code calculates both prices and then has to say which number answers which request. She considers labeling each reply with the function's name, and she has the price as a bare string.

Claude Managed Agents matches replies by event ID. Each request for a custom tool, meaning a tool the client runs, arrives as an `agent.custom_tool_use` event with an `id` such as `sevt_abc123`. The `user.custom_tool_result` reply copies that `id` into `custom_tool_use_id`. Its `content` field is a list of content blocks, so the price goes inside a text block:

```python
client.beta.sessions.events.send(
    session_id=session.id,
    events=[
        {
            "type": "user.custom_tool_result",
            "custom_tool_use_id": event.id,
            "content": [{"type": "text", "text": "Posters: 84.00 for 20"}],
        }
    ],
)
```

In this Anthropic Python SDK call, `event` is the poster request.